**When an eval estimate exceeds the budget**

Suppose the projected cost of a full eval run for a Claude app comes in higher than the team will accept. The input set can shrink to the cases that discriminate, dropping ones that always pass or always fail. Caching can be used more aggressively. If a model does the grading, a cheaper model can take that judge role. These three options are the eval's cost levers.